**Q: A colleague told me that US federal agencies actually have a deadline for adopting Zero Trust, and that it's 2027. Did she get that right?**

She did. According to Anthropic's Zero Trust for AI agents guide, the United States requires all federal agencies to adopt Zero Trust by 2027. The guide names three governments that have already published Zero Trust guidance: the United States, the United Kingdom and Australia. Of those three, the guide attaches the 2027 requirement to the US and its federal agencies.